**Test plan: pinning the Microsoft Foundry model lists for on-demand compaction**

On-demand compaction is a beta feature of the Messages API in which an application sends the `compaction` parameter and Claude answers with a summary block. Microsoft Foundry has two model lists for it, one per hosting option. These Python tests record both lists by display name, so an accidental edit to an application's configuration fails early.

```python
FOUNDRY_ON_ANTHROPIC = {
    "Claude Fable 5.2", "Claude Fable 5.1", "Claude Fable 5",
    "Claude Mythos 5.2", "Claude Mythos 5.1", "Claude Mythos 5",
    "Claude Opus 5.6", "Claude Opus 5.5", "Claude Opus 5",
    "Claude Opus 4.8", "Claude Opus 4.7", "Claude Opus 4.6",
    "Claude Sonnet 5.6", "Claude Sonnet 5.5", "Claude Sonnet 5",
    "Claude Sonnet 4.6", "Claude Haiku 5.5",
}
FOUNDRY_ON_AZURE = {
    "Claude Opus 5.5", "Claude Opus 5", "Claude Opus 4.8",
    "Claude Sonnet 5.6", "Claude Sonnet 5.5", "Claude Sonnet 5",
    "Claude Haiku 5.5",
}

def test_sizes():
    assert len(FOUNDRY_ON_ANTHROPIC) == 17
    assert len(FOUNDRY_ON_AZURE) == 7

def test_opus_5_6():
    assert "Claude Opus 5.6" in FOUNDRY_ON_ANTHROPIC
    assert "Claude Opus 5.6" not in FOUNDRY_ON_AZURE
```

`test_sizes` guards the main difference: Microsoft Foundry (hosted on Anthropic) supports 17 models for the beta, and Microsoft Foundry (hosted on Azure) supports 7. The Azure-hosted seven are three Opus models, three Sonnet models and Claude Haiku 5.5.

`test_opus_5_6` covers an easy mistake. Claude Sonnet 5.6 appears in both sets, which tempts a developer to assume the same of Claude Opus 5.6. That model supports on-demand compaction on the Anthropic-hosted Foundry offering and on both Google Cloud offerings, but it is not listed for the Azure-hosted one, whose Opus models are Claude Opus 5.5, Claude Opus 5 and Claude Opus 4.8.

The larger set can be reused: the same 17 names form the complete list for Claude Models on Google Cloud, both Anthropic managed and Google managed.